# Code review: adding a proxy for a Linux SSH host

**Context.** A Linux build host serves SSH remote sessions for Claude Desktop on third-party (3P) and reaches the inference endpoint only through a proxy. The change creates the host's first Claude Code managed settings:

```json
{
  "env": {
    "HTTPS_PROXY": "http://proxy.example.com:8080"
  }
}
```

**Comment 1: the location is valid.** `HTTPS_PROXY` belongs under `env` in the host's managed settings or in the SSH user's `~/.claude/settings.json`. It shouldn't go in a project's settings.

**Comment 2 (blocking): the policy would be replaced.** The remote server normally starts the Claude Code engine with the policy from the managed configuration, along with any inference credential that Claude Desktop passes. All file reads, edits, shell commands, and git operations then run on the host, in the working directory that the user chose. Because these are the host's first managed settings, they would replace that policy for sessions on the host. Add `parentSettingsBehavior`:

```json
{
  "parentSettingsBehavior": "merge",
  "env": {
    "HTTPS_PROXY": "http://proxy.example.com:8080"
  }
}
```

**Comment 3: on the alternative of `/etc/profile.d`.** Claude Desktop 20.3155.0 or later can use proxy and certificate variables from the SSH user's login shell, but a message has to fail first. When the user sends another message, Claude Code starts with those variables. Claude Code's settings avoid that failed message, so the approach in this change is preferable. Once it ships, the login shell's variables won't be used at all, since Claude Desktop skips them whenever managed settings on the device or host set a proxy or certificate variable.